**How a repeated `--tool` behaves**

A repeatable flag in `ant`, the Claude API's CLI, can appear more than once on a command, and its occurrences build an array. Every `--tool` appends one element, and `--event` works the same way. The command below creates an agent (a beta resource) whose tools array has two entries.

```bash
ant beta:agents create \
  --name "Research Agent" \
  --model '{id: claude-opus-5-6}' \
  --tool '{type: agent_toolset_20260401}' \
  --tool '{type: custom, name: search_docs, description: Search the documentation, input_schema: {type: object, properties: {query: {type: string}}}}'
```